# Study questions: the Orient step of ip-clause-review

These questions cover Step 1 of the workflow in `ip-clause-review`, a skill of the ip-legal plugin in Anthropic's anthropics/claude-for-legal repository that reviews the intellectual property clauses of agreements.

**What is Claude told to do in this step?** It reads the whole agreement once, fast, and answers five questions: what kind of agreement it is, which side the company is on for IP, who the counterparty is, whether consideration flows for the IP specifically, and what the governing law and venue are.

**Which agreement types are available?** The list runs: employment, consulting or SOW (statement of work), vendor MSA (master services agreement), in-license, out-license, collaboration or JDA (joint development agreement), settlement, acquisition or asset purchase, and other.

**How is the side described?** The company may be granting rights or receiving them, assigning IP or acquiring it, licensor or licensee.

**Can the side be set once for all reviews?** No. The skill says the question is "per-document, not a one-time setup answer." Its illustration is an in-house counsel who is on the receiving side while reviewing an employment agreement and on the granting side while reviewing an out-license the same day, so that the posture inverts.

**What is recorded about the counterparty?** Claude notes its name and its sophistication, classed as individual, startup or BigCo.

**What counts as consideration for the IP?** The options are salary, fee, royalty, upfront payment, equity or none.

**Why does governing law involve more than reading the clause?** Claude must also check the practice profile, the team's CLAUDE.md configuration file for the plugin, to see whether it flags that jurisdiction as escalate/never.